An appliance repair company wants its technicians to hop onto customer help calls from their phones, sometimes showing something or typing a message, and the product lead wonders whether that is a recognized way to embed Zoom. It is one of the four scenarios in the React Native Meeting SDK reference of the Zoom plugin, a partner-built Claude plugin in Anthropic's knowledge-work-plugins repository. The reference calls it the support/field workforce app.

In that scenario, agents join support calls and optionally use share and chat controls. Joining the call is the core action, and sharing and chat are optional additions. The product lead can therefore plan the technicians' app around joining calls first and decide separately whether to offer the share and chat controls.